The older Intuit QuickBooks connector for Claude retires in two stages, according to the Claude changelog of December 7, 2026. It leaves Claude Marketplace on December 22, 2026, and it stops working in January 2027. Its replacement is the new Intuit QuickBooks plugin, which users add from Plugins.